**Q: New to the TypeScript Agent SDK here. Can someone show me how to add one plugin folder to a running query, and how to tell that it worked?**

Call `reloadPlugins()` with an `addPlugins` list, then inspect the result. Here `q` is the `Query` object returned by `query()`:

```typescript
const result = await q.reloadPlugins({
  addPlugins: [{ type: "local", path: "/opt/my-app/plugins/reports" }]
});

console.log(result.plugins.map((plugin) => plugin.path));
```

The log line prints the install path of each plugin the session has loaded once the call returns. A successful load shows `/opt/my-app/plugins/reports` in that list. You'll also find the plugin's commands in `result.commands` and its subagents in `result.agents`. The path must be absolute, and you need Agent SDK v0.3.301 or later with Claude Code v2.1.301 or later.